No error value comes back to the app for certain faulty requests in signing in with Claude, currently in beta, because there is no redirect to carry one and the flow halts at an error page. Two things are worth checking. Are all parameters present and valid? If not, the fix belongs in the app's code. Is every requested scope enabled on the app's **Permissions** tab? If not, enable it there or leave it out. This behavior applies to a standard authorization request.